Five questions describe where a company stands before a new AI rule is applied, and each has a home in the ai-governance-legal plugin's CLAUDE.md practice profile. Rules that already apply sit under `Regulatory footprint`. The AI in actual use, with its conditions, is in `Use case registry`. Public or contractual promises appear in `AI policy commitments`, positions with vendors in `Vendor AI governance`, and existing assessment practices in `Impact assessment house style`. The skill that reads these five sections as its baseline is reg-gap-analysis, from Anthropic's anthropics/claude-for-legal repository.